**A request valid on one model may be invalid on the next**

Forced tool use passes on Claude Haiku 5.5 and is rejected by Claude Sonnet 5.5, so a request refused by the first can't be copied blindly to the second. When writing a retry yourself, confirm that the new model supports any async tools, that the value in `output_config.effort` is among its effort levels, and that `model` holds its ID for the platform in use. The reason is that the fallback model applies its ordinary request validation to the retry.